**What hangs off a workspace ID?**

*New to Anthropic's org management API. Once I've got a workspace's ID, what else can I look up underneath it?*

Two resources in the Admin API are nested under a workspace: its members and its rate limits.

| Resource | REST | Python SDK | CLI |
| --- | --- | --- | --- |
| Members | `/v1/organizations/workspaces/{id}/members` | `client.beta.organization.workspaces.members` | `ant beta:organization:workspaces:members` |
| Rate limits | `GET /v1/organizations/workspaces/{id}/rate_limits` | `client.beta.organization.workspaces.rate_limits` | `ant beta:organization:workspaces:rate-limits` |

Workspace members support `add`, `list`, `update` and `remove`, and workspace rate limits are read with `list`. Watch the spelling as you move between surfaces: REST and Python write `rate_limits` with an underscore, while the `ant` CLI writes `rate-limits` with a hyphen and joins the levels with colons.